**Multi-document agents (Claude Cookbook recipe)**

"Multi-document agents" is a Claude Cookbook recipe by Ravi Theja, published on March 2, 2024. It is a Python notebook that builds retrieval-augmented generation (RAG) over a large number of documents with LlamaIndex and Claude. The design follows the DocumentAgents concept. Every document gets its own ReAct agent, an agent that works through thought, tool action and observation steps before answering. Above those agents sits a top-level retriever, which looks at each incoming query and chooses the document agent that will handle it.